**`inference_geo` inside a session's `model` override (Claude Managed Agents)**

`inference_geo` is an optional key of the `model` object in Claude Managed Agents (beta, header `managed-agents-2026-04-01`), and an agent can pin a value for it. On CreateSession, the `agent_with_overrides` form allows a session-local `model` override, and an `inference_geo` inside that override is applied. Omitting the key from the override clears the agent's pin for that session.

```json
{
  "agent": {
    "type": "agent_with_overrides",
    "id": "agent_abc123",
    "model": { "id": "claude-opus-5-6", "inference_geo": "<geo>" }
  },
  "environment_id": "env_abc123"
}
```